`domino-datasets` is the part of the Domino Data Lab plugin for Claude devoted to working with Domino Datasets. The plugin's marketplace listing calls Domino Datasets "high-performance, versioned filesystem storage." Among the subjects this component covers are dataset creation, snapshots for versioning, sharing across projects, and mounting paths, for which the listing gives `/domino/datasets/`.